**I've always treated thinking and forced tool calls as mutually exclusive. Is that the rule?**

Only for one kind of thinking. Forced tool use in the Claude API means setting the `tool_choice` type to `tool` (a named tool) or `any` (Claude's pick). On models that accept it, such as Claude Opus 5, a forced call works together with adaptive thinking. The combination that returns an error is forced tool use with manual extended thinking, configured as `thinking: {type: "enabled"}`.

That distinction matters only where forcing is accepted at all. Claude Fable 5.2 and 5.1, Claude Mythos 5.2 and 5.1, Claude Opus 5.6 and 5.5, and Claude Sonnet 5.6 and 5.5 answer both forced types with a 400 error under any thinking configuration.